When a support operator at a bike-share company taps "approve", the Rust service unlocks the dock immediately, in the same line that sends the approval. The unlock function is a custom tool of a Claude Managed Agents session (beta), one that the client runs itself.

Sending `Allow` is only the first step. After allowing a paused call, store it in a `HashMap` under `call.id` with `approved.insert(call.id.clone(), call)` and keep reading the stream. The server echoes the confirmation as a `UserToolConfirmation` event. At that point remove the entry for `echo.tool_use_id`, and run the tool only when an entry was there and `echo.result` is `Allow`:

```rust
use anthropic::types::beta::sessions::events::{
    BetaManagedAgentsEventParams as UserEvent, BetaManagedAgentsStreamSessionEvents as Event,
    BetaManagedAgentsUserToolConfirmationResult as Decision, EventSendParams,
};

match event {
    Event::UserToolConfirmation(echo) => {
        if let (Some(call), Decision::Allow) = (approved.remove(&echo.tool_use_id), echo.result) {
            let output: String = run_custom_tool(&call.name, &call.input);
            let result = UserEvent::user_custom_tool_result(&call.id, output);
            client.beta().sessions().events()
                .send(EventSendParams::builder().session_id(&session.id).events([result]).build())
                .await?;
        }
    }
    _ => {}
}
```

`run_custom_tool` is the company's own function.